# Thinking Modes in the Claude Java SDK

Thinking is the reasoning Claude does before it writes an answer. The Claude API offers two ways to configure it, and the model generation determines which one a Java program should send.

The newer way is adaptive thinking, in which Claude itself judges whether a request calls for thinking and how much. It is the recommended mode for Claude 4.6 and later, a group that covers Fable / Mythos 5, 5.1 and 5.2, Opus 4.6+ and Sonnet 4.6+. Turning it on takes one builder call, because `MessageCreateParams.Builder` accepts a `ThinkingConfigAdaptive` object directly. The developer does not wrap it in a union type first.

```java
import com.anthropic.models.messages.MessageCreateParams;
import com.anthropic.models.messages.ThinkingConfigAdaptive;

MessageCreateParams params = MessageCreateParams.builder()
    .model("claude-opus-5-6")
    .maxTokens(16000L)
    .thinking(ThinkingConfigAdaptive.builder().build())
    .addUserMessage("What is 27 * 453?")
    .build();
```

The older way is a fixed thinking budget, a token count chosen by the caller. Models released before the 4.6 generation use it, through `.thinking(ThinkingConfigEnabled.builder().budgetTokens(N).build())`. Two limits apply to `N`: it cannot be smaller than 1024, and it must stay below the request's `maxTokens`. With `maxTokens` at 16000, a budget of 1024 is valid and a budget of 16000 is not.

Budgets have been retired in stages. On Opus 4.6 and Sonnet 4.6 they are deprecated. On Fable / Mythos 5/5.1/5.2, Opus 4.7+ and Sonnet 5+ they are removed, and a request that carries `budgetTokens` is answered with a 400. Adaptive thinking is the configuration to send on all of those models.